A seasoned Go reviewer looking over the Anthropic SDK for Go has drafted comments on a test helper that is exported, a context stored on a struct and a sample program that crashes on error. Before posting, he checks whether the project wants them.

The repository's own rules in `REVIEW.md` of anthropics/anthropic-sdk-go list five things not to report. An exported `Reset…ForTest` hook is fine, since its name says it is for tests. A `context.Context` field is allowed on a type whose `Next` takes no context, such as `WorkPoller`. `panic(err)` on a failed call in `examples/` is exempt. Reviewers also leave alone platform translation or request signing middleware that reads every request, and unknown keys dropped by a caller's own `json.Unmarshal` into a param type. Where his comments match these cases, he deletes them.